Claude for Microsoft 365 is one of the products Anthropic lists for sellers on its Claude for sales page. It produces proposal decks in the team's template with editable charts, quota and comp models with real formulas, and RFP responses with tracked changes, all without leaving Microsoft Office 365. Context carries across the apps and the user's Outlook threads.